**Where the test inputs for a Claude prompt come from**

Judging a prompt means running it once for each combination of prompt and input and then analyzing what comes back. That process needs a collection of inputs ready to insert into the prompt, such as descriptions of small AWS coding tasks. Claude Academy's "Building with the Claude API" course calls this collection the evaluation dataset, and it is the test data a developer prepares when setting up prompt evaluation for the Claude API.